**Doesn't Anthropic's 2026 Agentic Coding Trends Report say coding is now handed off to AI entirely?**

No. Anthropic's 2026 Agentic Coding Trends Report says that more routine coding tasks can be delegated to AI, but that humans are still reviewing the code. It explicitly rejects the label "fully delegated" and describes the work as highly collaborative instead. The report argues that the difference between full delegation and close collaboration matters in two ways: it affects how organizations approach AI adoption, and it affects how they think about the evolving role of engineers.